A market analyst named Leila logs the printed output of every script Claude runs for her. The log comes up empty only for scripts that looked something up on the web, and she suspects her logger is broken.

It is not. In the Claude Messages API, when Python code that Claude ran with the code execution tool called the web search tool, the API returns an `encrypted_code_execution_result` block in place of `code_execution_result`. Standard output is then in encrypted form under `encrypted_stdout`, and there is no `stdout` field. The block still includes `stderr`, `return_code`, and a `content` array of `code_execution_output` blocks that each have a `file_id`.

Her Python logger, working on the parsed `code_execution_tool_result` block, can record those fields:

```python
result = block["content"]
if result["type"] == "encrypted_code_execution_result":
    print("stdout is encrypted")
    print(result["return_code"], result["stderr"])
    print([out["file_id"] for out in result["content"]])
```